**`httpx2` objects passed to the `anthropic` 1.x client**

`Timeout`, `Limits`, the transports `HTTPTransport`, `AsyncHTTPTransport` and `MockTransport`, and whole clients (`Client` or `AsyncClient` given as `http_client=`) must come from `httpx2` when they are passed to version 1.x of the `anthropic` Python SDK for the Claude API. `httpx2` is the API-compatible fork of `httpx` on which 1.x is built, so the class names are the familiar ones:

```python
import httpx2
from anthropic import Anthropic

client = Anthropic(timeout=httpx2.Timeout(60.0, connect=5.0))
```